**Handling loading, error and not-joined states in a Zoom React call**

A React video call built on `@zoom/videosdk-react` can be in three states where the call interface is not shown: the join is in progress, an error occurred, or the user is outside the session. Each can be handled with an early return driven by the `useSession` hook. `isLoading` yields the text "Joining session...", `isError` yields the line below, and `!isInSession` yields "Not in session".

```tsx
if (isError) {
  return <div className="error">Error: {error?.message}</div>;
}
```

The Zoom plugin in anthropics/knowledge-work-plugins follows this pattern in its complete example component, `VideoCall`.